**New admin here. My Claude Tag gateway just connected and now the dialog is asking about a bundle. What does that step do, and do I have to finish it?**

The step puts your gateway into an access bundle, and a gateway applies wherever its bundles apply. Pick an existing bundle from the **Access bundle** list, or make one: click **New bundle** if the dialog shows it, enter a **Bundle name**, and click **Create bundle**. Then click **Add to bundle**.

Doing so creates a connection in that bundle, with the gateway's host as its allowed website. A bundle created here applies nowhere until you choose places for it.

The step is optional. **Not now** finishes registration with no bundle, and the gateway's row in the **Gateways** table has an **Add to bundle** action for later.